Midway through a cached conversation on the Claude API, a user asks something much harder than before. For that turn alone, the application can append `Please think hard before responding.` to the end of the user message, and for an easy turn it can append `Answer directly without deliberating.` Neither one changes the cached prompt. When the appropriate thinking depth shifts partway through such a conversation, adaptive thinking can also be adjusted with per-message effort.